Dropping the `get` prefix is the whole fix for Java code that reads the base URL from the Anthropic backend. When the Claude API Java SDK moves to its release for API version `2026-10-21`, `getBaseUrl()` is no longer available on `AnthropicBackend`. Whatever your code did with the result can stay as it is, because the value returned by `baseUrl()` is identical.

```java
// backend is an AnthropicBackend; previously backend.getBaseUrl()
backend.baseUrl();
```